**Q: Our verification came through yesterday (yay!). We prototype on the Claude API and deploy on Microsoft Foundry. What do I put in as the model for Claude Mythos 5.2, and does it change at deploy time?**

Use `claude-mythos-5-2` in both places. That model ID selects Claude Mythos 5.2 on the Claude API and on Microsoft Foundry alike. It is also the ID on both Google offerings, Claude Models on Google Cloud (Google managed) and Claude Models on Google Cloud (Anthropic managed). The one platform with a different string is Amazon Bedrock (bedrock-runtime), where the ID is `global.anthropic.claude-mythos-5-2`. On all of these platforms the model remains restricted to organizations verified through Anthropic's verification programs.